Pro, Max, Ultra and Team are the plans with general availability of a way to let Claude use an API key that it never sees, in Claude Code cloud environments hosted by Anthropic. For organizations on the Enterprise plan, Owners are able to add such keys. Anthropic calls the keys and tokens stored in this way network secrets.